Claude Code's security review features, the `/security-review` command and the GitHub action, were in use at Anthropic itself when they were announced on August 6, 2025. Anthropic said it uses them to help secure the code its team ships to production, including Claude Code itself. It also said that, since being set up, the GitHub action had already caught security vulnerabilities in Anthropic's own code and prevented them from being shipped.